**Q: Can Claude's monthly recap go back further than a month? Also, why doesn't mine include what I did this week?**

Yes, it can cover a longer stretch. The recap of your Claude usage loads for the past month by default. Click the "Past month" dropdown at the top and choose past 3 months, past 6 months, or past year.

This week is missing because each range ends with the last full month, so the month in progress is left out. There is one exception: if you had no activity last month, "Past month" shows the current month so far. The recap is available on Free, Pro, Max, and Ultra plans (not Team or Enterprise) when memory is turned on.